The competitive framework in Step 4 (Competitive Intelligence) of the initiating-coverage skill's company research workflow maps competitors on key dimensions such as price, features and scale. It identifies the company's competitive advantages, notes its vulnerabilities, and assesses switching costs and network effects. The step then documents who the market leaders are, where the company ranks, its unique differentiators and its competitive threats. The skill is in Anthropic's anthropics/financial-services repository.